A token can be present and still be rejected by the Zoom MCP server. This happens if it has expired, if it has been revoked, or if it lacks the precise MCP scopes required by the tool being called. Users of the Zoom plugin for Claude recover by refreshing the token, putting the new value in `ZOOM_MCP_ACCESS_TOKEN`, restarting Claude Code and checking the MCP-specific granular scopes. The rejection arrives as code `-32001` with the message `Invalid access token`.